# Before and After: One Slow Tool, With and Without Claude Async Tools

Consider a coding agent on `claude-opus-5-6` whose custom `run_tests` tool needs 4 minutes.

**Before.** Claude calls the tool, and the agent stays silent until the application can return the one result.

**After.** With async tools in the Claude API, the exchange spans three requests. The first holds the user's task. The second is sent without delay and contains a result with `status: "running"`. In this example Claude responds that the tests are running and calls `wait`, the tool that lets it wait for a result. The application keeps that call unanswered for as long as the tests run. The third request delivers the `wait` result plus a second `run_tests` result, called a late result, and Claude reports the failed test.

**Code changes (Python SDK).** In `client.messages.create`, `tools` gains `{"type": "wait_20261101", "name": "wait"}` next to the `run_tests` definition. The history gains two results for one id, `toolu_01`:

```python
# Request 2 adds this block
{"type": "tool_result", "tool_use_id": "toolu_01",
 "content": "Started job 12. The tests are still running.", "status": "running"}

# Claude's wait call
{"type": "tool_use", "id": "toolu_02", "name": "wait", "input": {}}

# Request 3 adds both blocks in one user message
{"type": "tool_result", "tool_use_id": "toolu_02", "content": "A result arrived."}
{"type": "tool_result", "tool_use_id": "toolu_01",
 "content": "227 passed, 1 failed: test_login"}
```

The last block has no `status` because it is final.

**Resource changes.** Running and late results cost more input tokens than your output alone, since the API adds brief text to them. In a late result, each line of output brings one or two additional tokens. Declaring the wait tool might also add a short paragraph to the system prompt, which takes context window space without counting toward input tokens. The API supplies all of that text, and your code doesn't write or parse it.